# How to start a Sign in with Claude flow with PAR in Python

A pushed authorization request (PAR) sends the sign-in values from your server to `auth.claude.com`. This guide uses Python with `httpx` and `authlib`. Sign in with Claude is in beta.

In the code, `CLIENT_ID` and `REDIRECT_URI` are your app's values, `JWT_BEARER` holds the client assertion type, and `client_assertion()` returns the short-lived JWT from your identity provider.

**1. Create new values for every click and push them.**

```python
import secrets
from urllib.parse import urlencode

import httpx
from authlib.oauth2.rfc7636 import create_s256_code_challenge

AUTH = "https://auth.claude.com"

state = secrets.token_urlsafe(32)
nonce = secrets.token_urlsafe(32)
code_verifier = secrets.token_urlsafe(64)
code_challenge = create_s256_code_challenge(code_verifier)

response = httpx.post(
    f"{AUTH}/v1/oauth/par",
    json={
        "response_type": "code",
        "client_id": CLIENT_ID,
        "redirect_uri": REDIRECT_URI,
        "scope": "openid email",
        "state": state,
        "nonce": nonce,
        "code_challenge": code_challenge,
        "code_challenge_method": "S256",
        "client_assertion_type": JWT_BEARER,
        "client_assertion": client_assertion(),
    },
)
```

**2. Stop if the push failed.** An error means that the browser must not be redirected. Raise before you read the body.

```python
response.raise_for_status()
par = {
    "state": state,
    "nonce": nonce,
    "code_verifier": code_verifier,
    "request_uri": response.json()["request_uri"],
}
```

**3. Save `par` in the user's session.** The callback check, the code exchange and the ID token validation (Steps 2 to 4 of the flow) rely on the stored `state`, `nonce` and code verifier.

**4. Answer the click with a 302.** The target is the authorize endpoint, and its query has only two parameters.

```python
query = urlencode({"client_id": CLIENT_ID, "request_uri": par["request_uri"]})
redirect_to = f"{AUTH}/oauth/authorize?{query}"
```